**Q: We get lots of pull requests from a third-party bot. Will PR Steward pick those up like any other PR?**

Only if you list the bot. On github.com, Claude Code's PR Steward works on pull requests from another service's bot only when the `steward:` block in the repository's `.claude/skills/steward/SKILL.md` file lists that bot. An unlisted bot's pull requests are skipped.

In two situations, you fix failing checks on the bot's pull request yourself:

- The repository is on GitHub Enterprise Server.
- The pull request was opened by `claude[bot]`.

Listing the bot is necessary but not always enough. A **Steward** setting of **Manual**, the **Runs for** setting, or the **Excluded users** list can still keep PR Steward from starting on a listed bot's pull request.